Setting up the client SDK for Claude in Amazon Bedrock (`bedrock-mantle`) takes a pair of dependencies in four languages. Rust developers run `cargo add anthropic --features bedrock` and `cargo add tokio --features macros,rt-multi-thread`. Ruby needs `bundle add anthropic` and `bundle add aws-sdk-core`. PHP gets both in a single command, `composer require anthropic-ai/sdk aws/aws-sdk-php`. A Java build, whether Gradle or Maven, declares `com.anthropic:anthropic-java:3.27.0` and `com.anthropic:anthropic-java-bedrock:3.27.0`. In Maven the second one looks like this:

```xml
<dependency>
    <groupId>com.anthropic</groupId>
    <artifactId>anthropic-java-bedrock</artifactId>
    <version>3.27.0</version>
</dependency>
```